A developer who builds an `mcp.server.Server` instance by hand and runs it in-process with the Claude Agent SDK for Python can count on resources, prompts and every result content type arriving at the CLI verbatim. That full fidelity dates from SDK release 0.2.140, which stopped using hand-rolled JSON-RPC dispatch for in-process servers and switched to mcp's own in-memory transport.